"If you're a bank, it's worth an attacker's time to make special malware just for you," said Ben Smith, explaining why certain companies get targeted with custom attacks. Traditional security tools easily detect common malware, but this newer kind of threat is built for one specific company. Smith was speaking as VP of Engineering at Stairwell, in Anthropic's case study of how that cybersecurity company uses Claude.